The create-viz skill in the Data Analyst plugin of Anthropic's knowledge-work-plugins repository gives Claude a workflow of six steps for producing a chart in Python. Step one is to understand the request, which means determining the data source, the chart type, the purpose and the audience. Steps two and three are to get the data and select a chart type. Claude then generates the visualization, applies design best practices, and finally saves the chart and presents it.